**Will this trusted-device event reach you? Four gates in the Compliance API Activity Feed**

Suppose a member revokes a trusted device and you query the feed for `trusted_device_revoked`. That type belongs to the member's account, so its `organization_id` is `null`. The same holds for `trusted_device_enrolled` and `trusted_device_credential_rotated`, and for the step-up verification types `step_up_authentication_succeeded`, `step_up_authentication_failed`, and `step_up_credential_enrolled`. Work through these questions in order for a new event.

**Does the organization have a parent organization?** If not, stop. A standalone organization does not receive account-level activities.

**Has the parent organization verified the member's exact email domain?** Recording depends on it. Match the whole domain, because subdomains are counted individually. With only `example.com` verified, `ana@example.com` passes this gate and `ben@eu.example.com` does not until `eu.example.com` is verified too.

**Did the event happen after that verification?** Recording for a domain starts when the domain is verified. If Ben revoked a device on Monday and `eu.example.com` was verified on Wednesday, Monday's event is not added later, because the feed does not backfill.

**Is the request using a key for the parent organization?** No other key returns account-level activities, even when they were recorded.

| First "no" | Outcome |
| --- | --- |
| Parent organization | The organization does not receive the activity |
| Domain verified | The activity is not recorded |
| Timing | The activity is not backfilled |
| Key | The activity is recorded, but this request does not return it |